When month-end close calls for entries that have correct debits and credits and come with supporting documentation, Claude Cowork has a ready-made skill for preparing them. It is included in the Finance plugin, alongside seven other skills for close week. The name of the skill to use for this job is /journal-entry.